Dividing the character count by a fixed number is how a spreadsheet-analysis add-on guesses whether a user's workbook will fit into a Claude API request. The guess is sometimes wrong, and the user finds out only when the call fails. Claude Platform has a token counting API for this check: it estimates token usage before the messages go to Claude. The add-on can compare that estimate with the model's context window, which holds both the conversation and the new output, and trim sheets when the total looks too high. Checking first helps avoid two outcomes. Input that alone exceeds the window returns a 400 `invalid_request_error` on every model, and on Claude 4.5 models and newer, generation that hits the limit ends with `stop_reason: "model_context_window_exceeded"`. The count is an estimate, so the add-on should still handle both cases.